**Q: I've always assumed the fastest route is to pick the smallest Claude model that works, then tune effort afterwards. Any problem with that?**

Choosing in sequence can miss the best setup. Model, effort level and thinking setting form a single search space on the Claude API. A larger model at lower effort can beat a smaller model at higher effort on both speed and quality, and the reverse can happen too.

If you fix the model first, you never see the cases where another model at a different effort wins. Sweep the three together on your eval, treating each combination of model, effort and thinking as one configuration, and include models above your current one as well as below it.